An operations director is skeptical about AI at work. So far it has only talked: it suggests wording, explains ideas and leaves her staff to do the actual steps. She asks what would let it handle the job itself.

According to Anthropic, the Model Context Protocol (MCP) is what allows large language models (LLMs) to go beyond chat and perform real-world tasks. MCP is an open standard that connects LLMs with external systems, tools and applications so they can access data and take actions. Anthropic gives three examples: reading an email thread and sending a reply, accessing a codebase and deploying an update, and reviewing a design brief and generating a first draft. Each pairs getting information from a system with doing something with it.